**Q: Doesn't the marketing plugin's competitive-brief skill only look for content that we're missing?**

No, one of its five checks looks at where you are ahead. The competitive-brief skill in Anthropic's knowledge-work-plugins repository identifies content opportunities this way:

1. Topics competitors cover that you do not are potential gaps in your content strategy.
2. Topics you cover that they do not are potential differentiators to amplify.
3. Formats they use that you do not are format gaps that could reach new audiences.
4. Audience segments they address that you do not are underserved audiences.
5. Search terms they rank for that you do not are SEO content gaps.

The second check finds your own strengths, and the other four find what you lack.